**Every container in our fleet fires a Claude cache pre-warm on boot. I figured zero-token requests don't get billed, so this is harmless?**

Only the output side is zero. A pre-warm request, meaning a Messages API call with `max_tokens: 0` that loads a prompt prefix into the cache, is billed for no output tokens. If the prefix isn't in the cache yet, however, the request incurs a cache write charge, the same as any other request that writes that prefix.

So a container that boots while the prefix is uncached pays for a write. To see which boots did, log `usage.cache_creation_input_tokens` from each response. A value such as 5120 confirms that a write took place and how many tokens it covered.